**`preferredNotifChannel` set to `"terminal_bell"` in Claude Code**

`preferredNotifChannel` is the Claude Code setting that picks how notifications are delivered. With the value `"terminal_bell"`, Claude Code sends the bell character whatever terminal or profile you use. Put the entry in `~/.claude/settings.json`:

```json
{
  "preferredNotifChannel": "terminal_bell"
}
```

Apple Terminal needs one more step before the bell makes a sound: open **Settings > Profiles > Advanced** and turn on **Audible bell**.